An elevator-maintenance firm's Go engineer wants a single call meaning "take one job and run it" for the inspection-summary agent, to be triggered by an incoming notification. Searching the package turns up nothing of the kind.

The Go SDK has no `RunOne` helper for Claude Managed Agents self-hosted work, the jobs that your own worker claims in order to execute an agent's tools. Claiming and handling are separate steps. After the `session.status_run_started` webhook, build a work poller:

```go
poller := environments.NewWorkPoller(ctx, client, environments.WorkPollerOptions{
	EnvironmentID:      environmentID,
	EnvironmentKey:     environmentKey,
	BlockMs:            param.Null[int64](),
	ReclaimOlderThanMs: param.NewOpt[int64](2000),
	Drain:              true,
	AutoStop:           param.NewOpt(false),
})
```

Then call `worker.HandleItem` once for each `poller.Next()` item. The null `BlockMs` makes polling non-blocking, `Drain: true` ends the loop at an empty queue, and `AutoStop` is false because `HandleItem` force-stops the item itself. Run the loop in a goroutine off `context.Background()`.